A shipyard's internal Model Context Protocol (MCP) server hands out its tool catalog in several pages. The developer carefully looped through all of them in the setup script, then wrote the worker with a single listing call, and the crane-booking tools from page two were never registered.

Wrapping a server as custom tools in Claude Managed Agents (beta) involves two programs: the script that declares tools on the agent and the self-hosted worker that serves them. Each connects to the same server and lists its tools, in Python like this:

```python
await mcp_session.initialize()
listed = await mcp_session.list_tools()
```

When the list is paginated, declare every page and have the worker list the same pages. The worker answers only tools registered with it, and a declared tool that nothing serves pauses the session with a `requires_action` stop reason.